Scenario blocks in the dcf-model skill (Anthropic's anthropics/financial-services repository) keep Bear Case, Base Case and Bull Case assumptions apart. Each block opens with a merged section header and contains the full set of DCF assumptions across the projection years. A column header row showing those years, such as FY2025E and FY2026E, must sit immediately below the title. The skill's sample Base Case block looks like this:

```csv
BASE CASE ASSUMPTIONS (section header, merge cells across)
Assumption,FY1,FY2,FY3,FY4,FY5
Revenue Growth (%),16%,14%,12%,10%,9%
EBIT Margin (%),48%,49%,50%,51%,52%
```